**The `tool_search_tool_result` block**

`tool_search_tool_result` is an input block in the beta Messages API of the Claude API with required `content` and `tool_use_id` and optional `cache_control`. Its `content` is one of two objects. A `tool_search_tool_search_result` holds `tool_references`, an array of tool reference blocks. A `tool_search_tool_result_error` holds an optional `error_message` and an `error_code` of `invalid_tool_input`, `unavailable`, `too_many_requests` or `execution_time_exceeded`.

```json
{
  "type": "tool_search_tool_result",
  "tool_use_id": "srvtoolu_abc123",
  "content": {
    "type": "tool_search_tool_search_result",
    "tool_references": [{"type": "tool_reference", "tool_name": "get_weather"}]
  }
}
```